When a project's settings request screen reader mode but no flag, shell variable, or user setting enables it, Claude Code leaves the mode off and reports this at startup with the line `Screen reader mode is off: project settings can't turn it on`. A screen reader user resolves it outside the project files. One option is adding `"axScreenReader": true` to the user settings file, followed by a restart of Claude Code. The others are launching with `--ax-screen-reader` or setting `CLAUDE_AX_SCREEN_READER` to `1` in the shell.